**Deleting worktrees without losing unpushed commits**

Unpushed commits are never destroyed when git worktrees are removed from Claude Code's agent view, following a change in version 2.1.208. That release also made deletion cover worktrees whose branch was renamed, left a session's row in place whenever its worktree stays, and reset a reused worktree name to the current base. The agent view key that the deletion behavior belongs to is Ctrl+X.